Messages API support for search results covers all Claude models on seven platforms. Search results are `search_result` content blocks, which let Claude cite text that you supply. The platforms are the Claude API, Claude Platform on AWS, Claude Models on Google Cloud (Anthropic managed), Claude Models on Google Cloud (Google managed), Amazon Bedrock, Amazon Bedrock (bedrock-runtime) and Microsoft Foundry. On each of them, the status of the feature in the Messages API is Available.